**Glossary: system instructions in the Claude Messages API**

These terms describe the ways to give Claude operator-level instructions on models that support mid-conversation system messages, such as `claude-opus-5-6`, `claude-sonnet-5-6` and `claude-fable-5-2`. The feature is stable. On Amazon Bedrock's `bedrock-runtime` it works through InvokeModel only, not Converse.

**Top-level `system` field.** This request field holds instructions for the entire conversation. It remains available when the same request also has system messages in `messages`.

**Mid-conversation system message.** This is an entry in `messages` with `"role": "system"`. It takes effect at its position and applies onward. In a conflict with the top-level field, it wins for the turns that come after it.

**`content`.** As in a `user` or `assistant` turn, the value is a plain string or content blocks.

**Content-carrying message.** A system message carries content when it holds `text`, `tool_addition` or `tool_removal` blocks.

**Content placement rule.** A content-carrying message has two neighbors to satisfy. The turn directly before it must be a `user` turn, or an `assistant` turn that ends in a server tool result. Directly after it there must be an `assistant` turn or the end of `messages`. Every other position is rejected with a 400 error.

**Effort-only message (beta).** This system message has empty `content` and sets only `output_config.effort`, which changes the effort level partway through a conversation. It may follow any turn, and it is added after everything already sent.

**Consecutive system messages.** The API judges adjacent `system` entries together. An effort-only message that sits beside a content-carrying one is therefore held to the content placement rule.